Guests at a boutique hotel message a concierge bot built in Go. It has three functions ready (spa openings, late checkout and taxi booking), and the developer assumed they should be tucked into the request for the SDK to execute as Claude's answer streams.

For the streaming tool runner in the Claude API Go SDK, which is in beta, the tools to run are the first argument of `NewToolRunnerStreaming`. They form a `[]anthropic.BetaTool`, kept separate from the request params, which travel in the second argument.

```go
// tools is a []anthropic.BetaTool; params is a BetaMessageNewParams
runner := client.Beta.Messages.NewToolRunnerStreaming(tools, anthropic.BetaToolRunnerParams{BetaMessageNewParams: params, MaxIterations: 5})
```

The runner then builds each message and runs its tool calls. One case also involves `params.Tools`: setting `EagerInputStreaming` on a tool means adding a `BetaToolParam` there as well, and the handler must check its input because the runner doesn't validate it against the schema.